When an application on Claude Platform needs Claude to reach a conclusion quickly, or instead to deliberate, verify its work and explore alternatives before answering, one setting governs that choice. A low value generally produces faster conclusions, and a high value produces the slower, more deliberate behavior. Anthropic sums up the setting as telling Claude "how hard to work," and its name is effort.